Rerunning the earlier version of an agent system means running its earlier code. For that, a second working copy is created with `git worktree add`, holding the commit on which the last kept variant was scored. The eval is run from there and writes to the same results folder as the other runs. Each rerun's commit is written down, and the extra working copy is removed when the work is done. These steps are what Anthropic's `single-agent-loop` skill, in the single-agent-loop-kit repository, prescribes for the old side of a rerun after an unclear comparison.